The In-house path is the branch of the litigation-legal `/cold-start-interview` skill (anthropics/claude-for-legal) that runs when role == `in-house`. Users whose role is `firm-associate` or `solo` skip it entirely. It captures the frame that matters are triaged against, meaning the counsel's risk calibration, the dispute landscape and how the counsel writes. This is done once so that every matter intake reads from it. Where reasonable defaults exist they are offered, and the user can accept them, edit them or leave them blank to come back to.